# Handover memo: our self-hosted Claude Managed Agents cluster

You're taking over a Kubernetes deployment of self-hosted Claude Managed Agents. We autoscale the servers, run the egress gateway, maintain our own sandbox image, and copy files in and out of sandboxes with the Files API.

**Images, at every upgrade.** Build and push the egress gateway's image, tagged identically to the other images of the new release. Build and push `cma-filesync` from the new archive too; sandbox pods don't start without it. For our sandbox image, compare our Dockerfile with `kubernetes/sandbox/Dockerfile` in the new archive before you rebuild and push. If the image falls behind, sessions can be short of features or fail to start.

**Restarting stopped servers.** After a stop for an upgrade, rollback, or restore, the server's usual `helm upgrade` leaves autoscaled servers at zero replicas. Run it twice in a row. Add `--set server.autoscaling.enabled=false --set server.replicas=2` the first time, and keep those options on any retry. When the servers are ready, run it without them to restore autoscaling, and expect one server for a short while. If Helm reports a conflict, apply the documented fix for `.spec.replicas` conflicts.

**Secret names.** Our first install was 0.15.0 and our server values file has `earlierNames: true`, so the Secrets differ from the documented names:

| Contents | Documented | Ours |
| --- | --- | --- |
| Database password | `cma-server-db` | `cma-onprem-db` |
| Inference provider's credential | `cma-server-upstream` | `cma-onprem-upstream` |
| Server API key and encryption key | `cma-server-keys` | `cma-onprem-server` |